Debugging a slow quote in a bicycle-repair booking app means opening two screens: one for the app's own trace and one for the Claude activity. The developer matches them by comparing clock times and often guesses wrong.

OpenTelemetry API tracing on Claude Platform supports `traceparent` propagation. In distributed tracing, `traceparent` is the value that carries a trace's identity from one system to the next, so propagating it is the mechanism for connecting the app's trace with the Claude side instead of matching timestamps by eye.

Before relying on the connected view, the developer should know that API tracing has delivery rules, limits and delivery errors of its own. When expected data is missing from the monitoring tool, those are the things to check. The API tracing page at `https://platform.claude.com/docs/en/manage-claude/opentelemetry/api.md` covers `traceparent` propagation, the delivery rules, the limits and the delivery errors together.